The "Prompt evaluation" module comes second in the Claude Academy course "Claude with Google Cloud's Vertex AI". It presents a typical eval (evaluation) workflow, then has lessons on generating test datasets and running the eval. Two grading lessons follow, one on model based grading and one on code based grading, and a quiz on prompt evaluation ends the module.